**Q: `on-work.sh` in the MongoDB cookbook sandbox: what does it do, and what if the same session shows up twice?**

The `ant beta:worker poll` poller invokes `on-work.sh` once per work item in the self-hosted sandbox of the MongoDB Atlas cookbook for Claude Managed Agents. The script reads four variables set by the poller: `ANTHROPIC_WORK_ID`, `ANTHROPIC_ENVIRONMENT_ID`, `ANTHROPIC_SESSION_ID` and `ANTHROPIC_ENVIRONMENT_KEY`. It drains the work JSON arriving on stdin, then execs a per-session container with `--rm`, running in the foreground. A repeat causes no trouble, since the script is idempotent: a duplicate work item for a session that is already live is a no-op.